`prefix_mismatch_behavior`, when omitted from a request to Claude Fable 5.2 or Claude Mythos 5.2, leaves the Claude API to reject a failed prefix check with a 400, whatever the account. The prefix check tests whether the conversation preceding a replayed `thinking` block is unchanged. Neither model offers the record-only mode, in which a failing block is merely listed as a `thinking_mismatch_allowed` entry. Once replayed thinking blocks fail the check, only the value `"drop_block"` keeps the request from ending in that 400.